**Basic Get Connector Usage request with curl**

Get Connector Usage is a beta Claude API endpoint that returns per-connector usage metrics for an organization on a Claude Enterprise plan. A basic call looks like this:

```bash
curl https://api.anthropic.com/v1/organizations/analytics/connectors \
    -H 'anthropic-version: 2026-10-21' \
    -H "Authorization: Bearer $ANTHROPIC_API_KEY"
```

The API key goes in the `Authorization` header as a Bearer token and must have the `read:analytics` scope. The example sets the `anthropic-version` header to `2026-10-21`.